When an agent in the Claude Agent SDK for TypeScript is missing the tools of an SDK MCP server and a warning appears, the server's position may be the cause. Version 0.3.327 started ignoring such servers inside an agent's `mcpServers` and deprecated that placement; the remaining options kept working. Declaring them in the top-level `mcpServers` is the replacement, and the main session then receives their tools. The servers concerned are the ones built with `createSdkMcpServer()`.